**Q: Our script uploads a Plugin version and immediately tries to serve it, and gets a 409 `scan_pending`. Occasionally it's a 503. Should it give up or retry?**

Retry in both cases. If your Claude Enterprise organization has content scanning enabled, the Plugins API's Update Plugin endpoint (`POST /v1/organizations/plugins/{plugin_id}`) rejects any version whose `content_scan.status` is still `processing`. The response is HTTP 409 with `error_code` `scan_pending`, and the request can be sent again after the scan finishes.

The 503 has a different cause: the scan's outcome could not be read at the moment of your request. That failure is also retryable. Neither should be confused with a 400 `scan_failed`, which is a refusal based on an errored scan or on its assessment.